A forecast built from a professor's old exams helps a student decide how to divide study hours, but it does not predict the test. Anthropic's claude-for-legal law-student plugin states this limit through an inline marker, describing a forecast as "a weighting for study time, not a prediction." The marker is written `[UNCERTAIN — framing]`, and the skill that uses it is exam-forecast.